The MCP Agents Interest Group, or Agents IG, is a community group of the Model Context Protocol (MCP), and its charter gives its group type as Interest Group. Its mission is to make interactions with agent-backed systems interoperable over MCP. The group's attention goes to what happens at MCP interoperability boundaries, and it leaves the internals of hosts and servers alone.